The "recurrence-specific trap" in `solver_heuristics.md`, part of Anthropic's math-olympiad plugin, concerns recurrences b_{n+1} = P(b_n) where P is a polynomial of degree ≥ 2. Such a sequence grows doubly-exponentially, so a term like b_30 cannot be computed exactly. The solver should work in ℤ/2^m (or ℤ/p^m) from the start and prove b_n ≡ r_n (mod 2^m) by induction on n, not by computing b_n.